**Q: We split work between big and small models in our own agents. Was Pelanor planning the same kind of split for Agent Composer?**

Yes. Agent Composer is the Pelanor feature that turns a cost monitoring goal written in plain English into an automation built by Claude. According to Anthropic's case study on Pelanor, the plan was for Agent Composer to use Claude Opus for complex workflow creation and then faster models like Haiku for real-time execution. The case study described this in the future tense, for a feature it said would launch in August, and it gave no version numbers for the Opus or Haiku models involved.